A trigger for compaction at a token threshold starts a summary; it does not cap how large a Messages API prompt can get. Compaction runs at the first request whose whole prompt has already reached the trigger. In Anthropic's October 21, 2026 test on Claude Haiku 5.5, each user turn added 10,000 tokens of filler text, and the summary was written from the triggering prompt plus 44 tokens. That combined prompt went as much as 7,269 tokens past the trigger, so the largest prompt with a 90,000-token trigger held 97,269 tokens.